**Q: I've clicked through what feels like every page of the Zoom App Marketplace hunting for the state store secret for my Rivet app. It has to be in there with the other credentials, doesn't it?**

It isn't there, because Zoom does not issue this value. The Rivet SDK reference in the partner-built Zoom plugin for Claude says that you generate `RIVET_STATE_STORE_SECRET` yourself and should store it in a secret manager. This sets it apart from the other core keys, such as `RIVET_CLIENT_ID`, which are found in the Marketplace.

The key is the state store signing secret, and it is needed only for User OAuth. The reference's example `.env` uses a placeholder that you swap for your own generated value:

```env
RIVET_STATE_STORE_SECRET="replace-me"
```